Files can vanish when an agent is paused on a self-hosted Claude Managed Agents server, because a pause shuts down the sandbox of each of that agent's sessions. Anything stored only in a sandbox is lost with it and does not return on unpause. The deciding condition is whether the session has a `/workspace` volume: with none, the session's files last only as long as its sandbox does.